Which user wrote the flagged message? A team reviewing a Safety Case in the Enterprise Frontier Safeguards beta can prepare for that question in two ways. One is to send an opaque ID that later returns in the message's Transcript, which you do by setting `metadata.user_id`. The other, recommended by Anthropic and often worth starting early because earlier requests won't be in the logs, pairs your own user ID with the `id` (`msg_...`) of every Messages API response.